A backend engineer is writing a validator for the conversations her service sends to Claude. Her first draft allows two kinds of entry, one for the person and one for the model's replies, and she wonders whether that list is complete.

For the Claude API's beta Messages endpoint, `POST /v1/messages`, it is one short. The beta reference defines a single input message, `BetaMessageParam`, as a union of three types:

```
BetaMessageParam = BetaUserMessageParam or BetaAssistantMessageParam or BetaSystemMessageParam
```

Her validator therefore needs a third branch for system messages next to the user and assistant branches. The beta reference also describes `BetaSystemMessageOutputConfig`, a per-message output configuration carried on a `role:"system"` input message, so a system entry is a recognized kind of input message in that API.